**Does a 404 from Get Review Case mean the case doesn't exist?**

*My script treats every 404 from `GET /v1/compliance/review/cases/{case_id}` as "bad ID, no such case." I figured an access problem would look different. Is that safe?*

That assumption doesn't hold for this beta Claude API endpoint. Get Review Case returns an identical 404 in three situations: the case doesn't exist, your API key can't reach the case, or Anthropic hasn't sent the case. A compliance review case is a record of an organization's messages that Anthropic flagged and sent to the organization to review. Since the response is the same each time, the 404 can't tell you which situation applies, and your script's error message shouldn't claim that the ID is wrong.